A game studio's security lead wants her on-call developers to work through reported vulnerabilities each week, closing false alarms and starting patches, but she wants to keep control of settings and membership herself. The Triage role in Claude Security fits that split. Claude Security is a beta capability in Claude.ai for Claude Enterprise accounts, and it organizes scanned repositories into Projects. A member with Triage on a Project can view findings, update their status, and start fixes. She clicks Share in the Project and assigns Triage to each developer. They can then mark a finding as fixed, dismiss it, or click "Fix" to open Claude Code. Managing settings and access belongs to the Full role, which she keeps.